# How to Add a Project Tag Value with curl

These steps add one value to a project tag key's list with the Claude Admin API's Add Project Tag Value endpoint.

**1. Confirm access.** The Admin API for project tags is in beta and is offered to eligible Claude Enterprise organizations. An organization without access to project tags receives `404`.

**2. Get the right credential.** The endpoint accepts an organization-level Admin API key with the `write:project_tags` scope. Put that key in `ANTHROPIC_API_KEY`.

**3. Identify the tag key.** Set `PROJECT_TAG_KEY_ID` to the ID of the key you want to extend. The ID starts with `tkey_` and fills the `{project_tag_key_id}` slot in `POST /v1/organizations/apps/project_tag_keys/{project_tag_key_id}/values`.

**4. Send the request.** The `-d` flag makes curl send a POST with a JSON body.

```bash
curl https://api.anthropic.com/v1/organizations/apps/project_tag_keys/$PROJECT_TAG_KEY_ID/values \
    -H 'Content-Type: application/json' \
    -H 'anthropic-version: 2026-10-21' \
    -H 'anthropic-beta: ce-project-tags-2026-10-09' \
    -H "Authorization: Bearer $ANTHROPIC_API_KEY" \
    -d '{
          "value": "x"
        }'
```

Replace `"x"` with the text you want on the list.

**5. Know which headers you can drop.** The `anthropic-version` header is optional. The `anthropic-beta` header is required on every request, and it must contain `ce-project-tags-2026-10-09`. Leaving it out produces a `404`, the same status returned to an organization that lacks access. With raw curl you write this header yourself, whereas the SDKs and the `ant` CLI send it automatically.

**6. Read the result.** A `200` response carries the value's record, including the `value` text and the `project_tag_key_id` it belongs to.